**A cost-effective way to boost intelligence on the Claude Platform**

Raising intelligence in a cost-effective way was one of the things Anthropic offered to teach in a Code with Claude session, and the approach it named for this was the advisor strategy. A second topic on that agenda was a live demonstration of prompt caching done well, described in the billing as "what great prompt caching looks like." Both appeared in the session titled "Getting more out of the Claude Platform."